A reporting script that validates API responses against a hard-coded list of products or fields needs new entries for the new unified Claude experience, the Enterprise offering shown to admins as Chat and Cowork unified. Examples are the `chat_cowork_unified` product value and the `chat_cowork_unified_daily_active_user_count` field. New credentials aren't part of the change: access keys an organization already uses for the Cost and Usage API and the Analytics API continue to work.